Kwame wants his hosted agent to look up orders in MongoDB Atlas. His first idea is to paste the connection string into the agent's instructions, which would hand the database password to the agent itself.

Claude Managed Agents, which runs the agent loop and sandbox on Anthropic's side, can reach MongoDB Atlas without that. The Claude Cookbook describes three credential-safe data paths: a host-side custom tool, a self-hosted sandbox, or self-hosted MCP. In all three, the MongoDB secret stays on the developer's side of the boundary, and no platform-level MongoDB integration is required.

With the host-side custom tool, for example, the agent emits an `agent.custom_tool_use` event and the session idles with `requires_action`. Kwame's Python process then runs the `pymongo` query and returns a `user.custom_tool_result` event. The credential never leaves that process.